**Testing `MCPClient` directly**

`MCPClient`, the custom Python client class for the Model Context Protocol (MCP) in the Claude Academy course "Building with the Claude API", can be tested on its own. It is used as an async context manager with `command="uv"` and `args=["run", "mcp_server.py"]`. The test calls the client's `list_tools()` method, which gets the server's available tools, and prints the result.

```python
async with MCPClient(
    command="uv", args=["run", "mcp_server.py"]
) as client:
    result = await client.list_tools()
    print(result)
```

The MCP server's tool definitions should appear in the output.